**Two collection mistakes in the review-reputation skill, compared**

The review-reputation skill is part of Anthropic's Small Business plugin, published in the GitHub repository anthropics/knowledge-work-plugins. Its gotchas file, a list of mistakes paired with their corrections, covers two errors that Claude can make while gathering customer feedback from connectors, the links to an owner's outside tools. One error raises an alarm that is not needed, and the other misses complaints that exist.

| | HubSpot | Gmail |
|---|---|---|
| Situation | The ticket query returns 0 tickets | A keyword search looks for complaints |
| Mistake | Treating the empty result as an error | Using a keyword list that is too narrow |
| Stated reason | Test portals and new accounts legitimately have 0 tickets | Customers don't use standard complaint keywords |
| Cost | A warning creates noise and erodes trust | A theme is missed |
| Correction | Record the zero and continue | Search broadly and filter later |

For HubSpot, the skill tells Claude to write `HubSpot tickets: 0` in the report's Sources section and move on. A connector issue is to be flagged only if authentication itself fails.

With Gmail, the concern is vocabulary. According to the gotchas file, a 1-star experience often surfaces as "took forever" or "never again," not as "disappointed." A search built on formal complaint words can therefore pass over the messages of unhappy customers. The skill accepts that a broad list pulls in irrelevant email, and it leaves the separation of signal from noise to theme extraction, the step that groups feedback into themes such as slow shipping. Its reasoning is that over-inclusion is cheaper than a missed theme.